`APIResponse` and `AsyncAPIResponse` serve both response accessors in the `anthropic` Python SDK 1.x. `.with_streaming_response` already returned them in 0.x, and from 1.x `.with_raw_response` returns them too: `APIResponse` on a sync client and `AsyncAPIResponse` on an async one. They replace `LegacyAPIResponse`, which `.with_raw_response` returned on both kinds of client in 0.x. Because the streaming accessor keeps its classes, code written against `.with_streaming_response` needs no edits.